# Worked Example: Rewriting a Short Story Prompt for Claude

**The starting prompt**

```
Write a short story about a character who discovers a hidden talent.
```

Sending this to Claude is a roll of the dice. The reply might be a comedy or a drama, might feature five characters or only one, and might run to 2,000 words or stop at 200.

**Rewrite A: describe the output**

The first rewrite uses quality guidelines, which list attributes that the finished text should have.

```
Write a short story about a character who discovers a hidden talent.

1. Keep under 1,000 words
2. Include a clear action that reveals the character's talent
3. Include at least one supporting character
```

Line 1 is a length constraint, line 2 is a structural requirement, and line 3 is a content specification.

**Rewrite B: describe the procedure**

The second rewrite uses process steps, which are specific steps for the model to follow.

```
Write a short story about a character who discovers a hidden talent.

1. Brainstorm 3 talents that would create dramatic tension
2. Pick the most interesting talent
3. Outline a pivotal scene that reveals the talent
4. Brainstorm 3 supporting character types that could increase the impact of this discovery
```

Steps 1 and 4 ask for several candidates, step 2 asks for a choice among the talents, and step 3 asks for a plan of the key scene. A sequence like this makes Claude work through different options and considerations before it produces the final story.